Two days before shipping an Unreal training simulator with Zoom meetings inside it, release engineer Devon notices that some method names in the code came from notes a colleague wrote long ago. He asks whether those names can still be trusted.

He should check them. The Meeting SDK Unreal runbook in the Zoom plugin of Anthropic's knowledge-work-plugins repository warns that SDK and API names can drift by version, and it says to validate current names against the docs or raw-docs before release. It lists two official references:

- https://developers.zoom.us/docs/meeting-sdk/unreal/
- https://marketplacefront.zoom.us/sdk/meeting/unreal/MSDKUnrealSDKreferencedocs.html

It also lists two raw-docs folders in the repo:

```
raw-docs/developers.zoom.us/docs/meeting-sdk/unreal/
raw-docs/marketplacefront.zoom.us/sdk/meeting-sdk/unreal/
```

Devon compares each SDK name in his code with those references before he signs off on the build.